Handing a Claude Managed Agents agent its first instruction from Python needs three layers of nesting: the words go in a text block, the block goes in the `content` list of a `user.message` event, and the event goes in a list passed at session creation.

```python
first_message = {
    "type": "user.message",
    "content": [{"type": "text", "text": "Review the auth module."}],
}

session = client.beta.sessions.create(
    agent=AGENT_ID,
    environment_id=ENVIRONMENT_ID,
    initial_events=[first_message],
)
```

`AGENT_ID` refers to an agent created beforehand. The outer list is the `initial_events` argument, and supplying it starts the agent loop in this same call.